**How Claude Code teammates find each other**

Teammates in an agent team can learn who else is on the team by reading the generated team config, which records a name and an agent ID for every member. Agent type is recorded less uniformly. It is always `team-lead` for the lead session, it matches the built-in type or subagent definition that the lead named at spawn for a teammate, and it is absent when no type was named. All of these entries live in the `members` array of `~/.claude/teams/{team-name}/config.json`. The feature is experimental and needs `CLAUDE_CODE_EXPERIMENTAL_AGENT_TEAMS=1`.